A freelance developer is about to start a client project with an AI agent and wants a short checklist to run through first. The CodeRabbit team's best practices, published by Anthropic on May 27, 2026, cover four questions. On the outcome and how to measure it: be explicit in specifications to the AI, and also define what you want in the MPP (maximum possible product). On implicit assumptions: ask Claude what is missing, and whether any parts of the plan are coming out as implicit assumptions instead of explicit specifications. On easily forgotten workflows and edge cases: ask Claude to help identify places or cases you may not have considered. On knowing the output matches intent before rollout: create a record of work, a chronicle of planning artifacts that is saved and reused.